While drafting a message to a caterer, Sam, an events coordinator, picks a Microsoft tag by mistake, and the Claude pane switches to "Claude is unavailable for this email". He removes the tag and wants to know when Claude comes back.

His company uses sensitivity label blocking, available on Enterprise plans for members signed in with an account in the Claude organization. It keeps Claude from reading content with chosen Microsoft Purview sensitivity labels. In Claude for Outlook, that message means the email or draft has a blocked label, and the usual options are to select another email or ask the admin.

Claude reads a received email's label through Microsoft Graph and a draft's label from Outlook. A label change on a draft normally shows in the pane at once. If Sam's does not, Claude reads the label again the next time he acts in the pane.